Groups and roles in Claude Enterprise handle differences between business units inside a single organization, the boundary around members, groups, settings, and data. Separate spend caps, different connector settings, or a stricter posture for one unit are group-and-role work and are not reasons to split into several organizations. An example company, Pluto, has five business units, one Anthropic contract, one identity provider, and no need to isolate any unit's data. It runs one organization and tightens controls on its regulated Payments & Trust unit through groups and permissions.